A caterer reads a drafted apology to an unhappy client and finds it too vague: it says things have changed without saying what. The worked example for the review-reputation skill in Anthropic's small-business plugin shows an owner fixing exactly this. Ray Okonkwo of the sample business Okonkwo Mechanical is replying to a one-star Google review from Jul 12 about a nine-day wait for a part. The draft says "we've changed how we order parts." Before approving it, Ray changes the phrase to "we now order the part before the tech leaves," because that is what actually changed. The reply now states the specific change the business made. His correction also goes into the voice profile notes, the skill's notes on how the owner words things.